An agent sends its follow-up request 90 seconds after receiving a long answer from the Claude API, yet the cached prefix has already expired. If that answer took 4 minutes to generate, the miss is expected: only about 1 minute of a 5-minute lifetime remained when the response arrived. Claude prompt caching counts an entry's TTL (time-to-live) from the moment the writing or reading request starts, so generation time is part of the countdown. The gap to watch is start to start, here 5.5 minutes.